The `linkedin-results-recap` skill, included in the Claude marketplace plugin LinkedIn Ads Skills by PaidSync.ai, writes a plain-words recap of LinkedIn ads results for a period. Per its listing, the recap reports spend, leads and website conversions against target and against the period before. It also explains what moved those numbers and which campaigns, ads and audiences were responsible.